**Terminal value as a share of EV: is 50-70% the range the financial-analysis plugin's DCF command expects?**

Yes. According to the discounted cash flow (DCF) command in the financial-analysis plugin of Anthropic's anthropics/financial-services repository, terminal value should be 50-70% of enterprise value (EV). The command lists this as one of the checks that Claude is told to run after the DCF is complete. Its example output, which uses sample figures, shows how a passing result is reported:

```
- Terminal Value: 62% of EV (within normal range)
```

The 62% is only an illustration, while 50-70% is the range that the command states.